**I inherited a channel where Claude Tag posts things on a schedule. How do I see what's running, and how do I turn one off?**

Ask Claude Tag which routines are set up in the channel, and it will list them. Routines are the scheduled jobs it carries out, such as posting a metric chart every morning. To stop one, tell Claude which routine you mean by naming it. Get that list before you add a new routine, too, so you can see what the channel already has scheduled.